**Problem report:** I added the beta, so this can't be a beta issue. My Claude call through Amazon Bedrock's InvokeModel API still fails with `messages.2.output_config: Extra inputs are not permitted`. What does the 2 mean, and what's left to check?

**Diagnosis:** The number is an index into your `messages` array. In the 400 error `messages.N.output_config: Extra inputs are not permitted`, `N` identifies the `system` message that sets `output_config.effort`. That setting is per-message effort, a beta feature for changing effort mid-conversation, and the error can appear when either of its two requirements is unmet. First, verify that the beta you sent is exactly `mid-conversation-output-config-2026-07-01`. Second, verify that your model supports per-message effort on `bedrock-runtime`, because the right beta on an unsupported model can return the same error.